Omar runs a small team that ships a bot for joining Zoom meetings from Windows. A customer asks what the bot does when the meeting host asks it to turn its microphone on, and Omar realizes he has to decide.

In the Zoom Windows Meeting SDK, a host's request to unmute arrives in the audio listener callback `onHostRequestStartAudio(IRequestStartAudioHandler* handler)`. The handler is the object through which the app answers. The Zoom plugin's architecture guide implements it this way:

```cpp
void AudioEventListener::onHostRequestStartAudio(IRequestStartAudioHandler* handler) {
    std::cout << "[AUDIO] Host requests unmute" << std::endl;
    // Auto-accept or ignore based on your logic
    if (handler) {
        handler->Accept();  // or handler->Ignore()
    }
}
```

The example confirms that the handler is non-null and then calls `handler->Accept()`. The alternative is `handler->Ignore()`, and the guide leaves the choice between the two to the app's own logic.